A contractual clock can expire unnoticed if a nonconformance report (NCR) stays quiet about parts that plausibly shipped. The claude-for-manufacturing plugin's NCR contract therefore handles unverified customer locations explicitly. Because nothing yet places parts at a customer, `escape_occurred` remains false and `escape_detected_at` remains null, but `escape_possible` is set to true. A named shipment check goes on the NCR, together with a notification draft stating that it is sent only if that check finds parts shipped. The contract sums up the rule by saying that unchecked is not "no escape".